**What does "default effort" mean in Anthropic's model comparison table, and what if a model has nothing in that column?**

The column gives the value that the `effort` parameter takes on the Claude API when a request doesn't set it. Effort steers adaptive thinking, the mode where the model decides how much to think. An empty entry means the model does not support the parameter.

The values split into two groups:

- `high`: Claude Sonnet 5 (a legacy model) and Claude Fable 5.2
- `medium`: Claude Opus 5.6, Claude Sonnet 5.6, and Claude Haiku 5.5

A request with no effort setting therefore runs at `high` on Claude Sonnet 5 but at `medium` on Claude Sonnet 5.6, although both are Sonnet models.